An athlete who wants to know how their training load, fitness, fatigue and form are trending can put the question to Claude in ordinary words. The reply draws on the athlete's own numbers when Claude has the plugin that connects their fitness apps. This is how the Claude marketplace listing describes the athletedata plugin.